**Claude Code behind an LLM gateway seems to misjudge the window**

*We route Claude Code through an LLM gateway and refer to the model by our own alias. Compaction timing looks wrong for the model we're really using. Could the alias be involved?*

It could. Claude Code makes an assumption about context window size for your model ID, and with a custom ID, such as an LLM gateway alias, that assumption can be wrong. Since the moment of automatic compaction (the pass that summarizes your conversation history) depends on the model and configuration, check for a mistaken window size when the timing surprises you. You aren't stuck with the assumed value: Claude Code lets you correct the window for a gateway or custom model ID.